**We're moving our TypeScript Claude code from `stream: true` to `client.messages.stream()`. Does error handling change?**

For a connection that drops in mid-stream, yes. The Claude TypeScript SDK reports that failure differently depending on how you stream:

- With `stream: true`, you get the runtime's own error, such as `TypeError`, and that's what your current code has to catch.
- With `client.messages.stream()`, the dropped connection surfaces as `AnthropicError`.

After the move, then, update the dropped-connection handler to look for `AnthropicError`. In neither style does `APIError` cover a dropped stream, although it does catch an error event that the API sends within the stream.